`client.beta.messages.create` in the Python SDK is called again, with the same beta and edit, for the turn that follows a compaction. Threshold compaction is the beta Claude Messages API feature that summarizes older context into a `compaction` block. With the earlier response content already appended to `messages`, the client adds the next user message to that same list and repeats `betas` and `context_management`:

```python
messages.append({"role": "user", "content": "Now add error handling"})

response = client.beta.messages.create(
    betas=["compact-2026-01-12"],
    model="claude-opus-5-6",
    max_tokens=16000,
    messages=messages,
    context_management={"edits": [{"type": "compact_20260112"}]},
)
```